A project that a colleague shared with you in the web app won't come across to Claude Desktop, and neither will files you added to someone else's project. History from claude.ai is out of reach as well, along with data from other AI assistants. These are limits of the import that brings your own conversations and self-created projects into Claude Desktop connected to Claude for Government, known as the Claude for Government Web import.